`CallWithBearerToken` is a route-less, authentication-layer IAM action on Claude Platform on AWS, and it does not bind to a workspace ARN. Principals that authenticate with an API key rather than SigV4 need it in addition to their other permissions. It goes in an Allow statement with `"Resource": "*"`, such as the one holding `ListWorkspaces`:

```json
{
  "Effect": "Allow",
  "Action": [
    "aws-external-anthropic:ListWorkspaces",
    "sts:TagGetWebIdentityToken",
    "aws-external-anthropic:CallWithBearerToken"
  ],
  "Resource": "*"
}
```